Vuetify MCP is meant, according to its Claude marketplace listing, for moments when an agent needs current Vuetify APIs "instead of training-cutoff guesses." The listing gives four example uses of this hosted Model Context Protocol server: installing a Vite/Nuxt app the documented way, looking up VBtn props, migrating a v3 project, and pulling a v0 (Vuetify0) selection/form primitive before inventing one.